**Why am I getting an `AnthropicError` just from touching `actionURLs` on `userProfiles` with the TypeScript AWS package?**

The error is intentional. Version 0.9.0 (2026-10-20) of the AWS SDK package in Anthropic's TypeScript SDK repository (`packages/aws-sdk` in `anthropic-sdk-typescript`) began throwing an `AnthropicError` when `actionURLs` is read on `userProfiles` or on `beta.userProfiles`. The reason is that the AWS gateway doesn't serve it. Reading the property is what triggers the throw, and moving to the beta path won't help, because `beta.userProfiles` was covered by the same change as `userProfiles`. Code that uses this package should avoid reading `actionURLs` on either one.